**Marking which custom tools only look and which ones delete**

Zanele defines two custom tools for an inventory agent: one looks up stock levels and the other removes records. She has been writing "SAFE" and "DANGEROUS" into their descriptions and wants a structured way to state the difference. She builds them with the `tool()` helper function in the Claude Agent SDK for TypeScript.

Version 0.2.27 added optional `annotations` support to `tool()` for specifying MCP (Model Context Protocol) tool hints. Four hints are named: `readOnlyHint`, `destructiveHint`, `openWorldHint` and `idempotentHint`.

For Zanele's tools, `readOnlyHint` suits the stock lookup and `destructiveHint` suits the record removal. Annotations are optional, so she can add them to the tools where they help and define others without any. Her project needs version 0.2.27 or later of the SDK.